# Review comments on a draft plan for Claude Console OAuth apps

A team is adding sign-up with Claude to its connector. Its product doesn't support signing in with Claude yet. The draft plan reads:

> 1. Create app A for the website's Claude sign-in.
> 2. Create app B for the connector.
> 3. Point the staging server at app A.
> 4. Publish everything before testing.

**On lines 1 and 2.** Merge these into one app. The identifier that a person receives, `sub`, differs from app to app, so someone who arrives through the website and later through the connector could end up with two accounts. Since no existing app handles signing in with Claude, create one that is a confidential client. Had the product already supported it, the existing app would be the one to open, even alongside a separate app for Linked billing.

**On line 3.** Testing is the place where a separate app is right. The test server is a copy of the connector and its authorization server that the listing doesn't use. Create a test app of the same client type, set it up the same way, register the test server's redirect URI, and give the server the test app's client ID.

**On line 4.** The test app can stay unpublished.

**Missing from the plan.** Signing in with Claude is a Beta Service. Add a line noting that it is provided under the team's agreement with Anthropic, such as the Commercial Terms of Service, along with the Service Specific Terms.